A graduate student uses Claude in a browser tab and wants it to sort the hundreds of research papers scattered across folders on his Windows laptop. He can't find any way to point the web interface at those folders.

The feature he needs is a desktop extension, a type of Claude connector that runs locally on the computer. Desktop extensions require the Claude Desktop app rather than the web interface, so he needs to switch to the app. On macOS or Windows, they let Claude interact with local applications, the file system and native features. Examples include local file access for reading and organizing documents, browser control for automated web tasks, and native application integration for working with desktop apps. Local file access is the one that matches his pile of papers.